The check-payments skill in Store Manager for Horoshop by MakeBox, a Claude marketplace plugin, compares a bank statement or a list of payments supplied by the seller with unpaid Horoshop (Хорошоп) orders. It then marks the confirmed orders as paid, but only after approval. The plugin's listing gives trigger phrases for the skill, including "check payments" and the Ukrainian "звір оплати".